A developer whose thread isn't allowed to use its model, or isn't allowed to run at all, shouldn't plan on the thread's scripts continuing. In Claude Managed Agents (beta) sessions with async tools, the server ends those scripts and closes their calls, each with a result that has `is_error` set to `true`. The failure surfaces as an `exhausted` error, a `session.error` event with a `retry_status` of type `exhausted`, and this particular one doesn't count as a stop.